**Claude asked for my tool, then nothing happened**

*I gave Claude a `get_weather` tool through the Messages API. The response requests the tool and stops there. Do I have to wire up every step after that?*

Something on your side has to run the function and report back, but you don't have to write that cycle. The tool runner in the Claude SDKs (beta) performs it: it calls the API, detects Claude's tool use requests, executes your functions, and feeds the results back. Then it goes around again. The repetition is called the agentic loop, and it ends when Claude stops calling tools. You supply the tool functions. The runner is offered for Python, TypeScript, Java, Go, Ruby, PHP, and C#.